During live incidents, an on-call troubleshooting agent has to stay within a promised response budget, while its overnight postmortem mode cares more that every plan finishes its thought. One length control will not suit both.

The Claude API advisor tool (`advisor_20260301`, beta), which lets an executor model consult a stronger advisor model, offers two. For the live mode, set `max_tokens` on the Messages API tool definition, for example 2048. It is a hard ceiling, the right choice when cost or latency needs a guaranteed bound.

For the overnight mode, bias the advisor toward brevity with a user-message request, which avoids the risk of a mid-thought cut but can be exceeded:

```text
(Advisor: please keep your guidance under 80 words. I need a focused starting point, not a comprehensive plan.)
```

The two can also be used together, with the prompt encouraging short advice and the cap bounding it.